The correlation table in the On-Call Kit's `test-failures.md` triage reference holds mined rows of the form "if you see X and Y, it means Z". Its four columns are If you see, And, It usually means, and Then. Every row carries provenance, stating how many times the pattern was seen and in which incidents. Rows marked unverified are hypotheses, not conclusions. In Anthropic's published worked example, the rows and their incident IDs are fictional.